The inbox-manager skill in Anthropic's Small Business plugin distinguishes a scheduling thread from an email that merely mentions a date. Its handoffs reference gives a pair of examples: "Can we do Thursday at 2" is scheduling, and "We finished Thursday" is not. Scheduling threads stay in inbox-manager, which drafts the reply itself, so a date appearing in a message is not enough to put it in that category.